**Decision guide: requests stopped because of spend on Claude Platform on AWS**

Two different spend controls can halt API requests on Claude Platform on AWS. They return different HTTP status codes and have different remedies.

| | Tier spend cap | Spend limit you set |
| --- | --- | --- |
| What it is | The monthly cap attached to the Start, Build, or Scale usage tier | A monthly organization or workspace limit |
| Status code | HTTP 429 | HTTP 400 |
| Resets | 00:00 UTC on the first day of the next month | 00:00 UTC on the first day of the next month |
| Earlier fix | Move to a higher tier | Raise or remove the limit |

**If the tier cap stopped you,** calendar-month usage has reached the cap and retries keep failing until the reset or a tier change. Request a higher tier to restore access sooner.

**If your own limit stopped you,** the fix is in your hands. Raising or deleting the limit ends the failures.

The email notice also points to the cause, because the recipients differ:

- A tier cap notice reaches the organization's **Email recipients** and the address used at AWS Marketplace sign-up.
- An organization limit notice reaches the organization's **Email recipients** and nobody else.
- A workspace limit notice reaches that workspace's **Email recipients**, or the organization's when the workspace has none, plus the AWS Marketplace sign-up address.

Neither control stops traffic at the exact dollar. Spend is computed at list prices and can lag recent usage by about 2 hours, so usage may pass the cap or limit first. You pay for that overshoot.